**Quick test to see if bubblewrap works before I finish setting up the Claude Desktop Code sandbox on Linux?**

With `bubblewrap` installed and `socat` not yet installed, run this in a terminal as a user who runs Code sessions (not as root, and not through `su` or `sudo`):

```bash
bwrap --unshare-user --unshare-net --dev-bind / / /bin/true
echo $?
```

The `echo $?` line prints the exit status of the `bwrap` command. If every run reports 0, go ahead and install `socat`; on Ubuntu 24.04 and later, look at AppArmor first, because it can block the sandbox even with both packages present. If any run reports something other than 0, leave `socat` off that machine and look into why `bubblewrap` won't start.